**A browser option is missing on a Team or Enterprise plan**

If you belong to a Team or Enterprise organization and can't find one of the ways Claude browses the web, ask your admin to review the browser use settings. On those plans, an owner governs both choices: Claude in Chrome, the extension that works in your own Chrome browser, and the built-in browser, which comes with Claude Desktop.